A site reliability engineer named Farid wants Claude to check failing GitLab pipelines from the on-call channel. He has drafted instructions telling teammates to paste a token into the conversation whenever Claude needs to call GitLab.

Those instructions are unnecessary with Claude Tag's GitLab connector. An admin with the Owner role or the Claude Tag Admin permission enters the personal access token of Claude's dedicated GitLab account in the connector's **Claude's personal access token** field. From then on, a component called Agent Proxy injects the token on every API request to the organization's GitLab host. The injection happens at the network boundary, outside the sandbox.

In a channel where GitLab applies, Claude returns results such as a project's open issues without prompting for credentials. The token authenticates API requests only, so cloning a private project or pushing over HTTPS still fails.